Sofia leads enablement at a marketing agency and wants a daily spreadsheet with a few columns: what kind of thing people made with Claude, whether it was shared, how many were made, and by how many people.

Those columns match the rows that the Claude API's Get Artifact Activity endpoint (`GET /v1/organizations/analytics/artifacts`, `read:analytics` scope required) returns in its `data` array. Two keys define each row's bucket. `artifact_type` is a string with a MIME type such as `text/markdown`, or `other`; Claude Code and Cowork artifacts report as `text/html`. `is_shared` is a boolean saying whether the artifacts have ever been shared.

Three numbers follow. `artifacts_created_count` is how many artifacts were created in that bucket on the requested day. `distinct_user_count` is how many different users created them. `published_artifacts_created_count` is how many of those artifacts have been published, and it never exceeds `artifacts_created_count`.